**Our LLM gateway already checks Microsoft Entra JWTs against our own API. Do we still have to hand out a separate gateway token for the Claude Office add-in, or stand up some service to issue one?**

Neither is needed. If the gateway validates the `aud` (audience) and `scp` (scope) claims against your own API resource, pass `gateway_auth_source=entra` to `build-manifest.mjs`, the manifest script in the `claude-for-msft-365-install` plugin. The add-in then sends the user's Entra access token directly as `Authorization: Bearer` on every gateway call and silently re-acquires it before it expires. That removes both the separate `gateway_token` and the hop through a bootstrap endpoint. Users get zero-input single sign-on: they open the add-in and start chatting.